**Where the PDF goes when a user asks Claude to save it**

Priya runs a contract-management product, and her remote MCP server is listed in the Connectors Directory. Users want to tell Claude "put this signed PDF in the Acme folder." She expected the bytes to arrive inside the tool call, but her logs show only a name and a size.

That is how uploads work in File Uploads and Downloads (`io.modelcontextprotocol/files`), an experimental MCP extension that may have breaking changes. Claude calls the tool twice:

1. The first call carries the file's name, type, size, and digest.
2. Her server answers with an upload target, an object that says where to send the file.
3. Anthropic's servers send the bytes to that target in her storage.
4. Claude calls the tool again with the same arguments, and her server runs it.

Her server needs MCP revision 2026-07-28 over Streamable HTTP. A connector that users add by URL gets no files.